An integration engineer has spent a morning hunting a bug in her importer. Some records show that an employee toggled the external tools Claude can use, but the before and after columns are both empty.

Her code is probably fine. In the Compliance API activity feed (`GET /v1/compliance/activities`), a `claude_user_settings_updated` activity reports a change to the MCP tools setting through an `mcp_tools_enabled` entry in `updates`. Its `current_value` and `previous_value` are optional maps of booleans, or null. Whenever the activity's `organization_id` is null, both are always null: the feed records that the change happened but doesn't return its values.

```json
{
  "type": "mcp_tools_enabled",
  "previous_value": null,
  "current_value": null
}
```

She should check `organization_id` first and label such rows "changed, values not returned". Even with `organization_id` set, the values can be partial, null or absent.